**Regular expressions in hookify rule patterns**

Hookify, a plugin in the anthropics/claude-plugins-official repository, uses markdown rule files whose YAML frontmatter holds a `pattern` in Python regex syntax. When the pattern matches, the message in the file's body is shown to Claude. The plugin's writing-hookify-rules skill teaches the regex basics a rule author needs.

Most characters stand for themselves, so `rm` matches "rm". A few carry special meaning and need a backslash before they match literally. The dot, which normally means any character, is written `\.` for a literal dot. Literal parentheses are `\(` and `\)`, and literal brackets are `\[` and `\]`.

The skill lists eight common metacharacters:

| Symbol | Meaning |
|---|---|
| `\s` | whitespace (space, tab, newline) |
| `\d` | digit (0-9) |
| `\w` | word character (a-z, A-Z, 0-9, _) |
| `.` | any character |
| `+` | one or more |
| `*` | zero or more |
| `?` | zero or one |
| `\|` (a plain vertical bar) | OR |

Five sample patterns combine these pieces:

```
rm\s+-rf         Matches: rm -rf, rm  -rf
console\.log\(   Matches: console.log(
(eval|exec)\(    Matches: eval( or exec(
chmod\s+777      Matches: chmod 777, chmod  777
API_KEY\s*=      Matches: API_KEY=, API_KEY =
```

The third line shows both uses of parentheses: the unescaped pair groups the alternatives, while `\(` matches the real opening parenthesis. The last line uses `*` rather than `+`, so it matches with or without a space before the equals sign.

Because the pattern lives in YAML, quoting matters. Inside a quoted string (`"pattern"`), backslashes have to be doubled, as in `\\s`. Without quotes, `pattern: \s` works as written, and the skill recommends unquoted patterns.